**Keeping a logging hook from holding up an Agent SDK agent**

By default, a Claude Agent SDK agent pauses until each hook callback returns. When a hook only produces a side effect, like sending a webhook, recording metrics, logging or notifying, it can let the agent proceed at once. The trade-off is loss of influence: such a hook cannot block the operation, modify it or inject context, so a guard that denies tool calls must not work this way. This mode is called asynchronous output, and a callback requests it by returning `async: true` in TypeScript or `"async_": True` in Python, where `async` is a reserved keyword.